**The workspace field that attaches a user profile**

`user_profile_id` is the field of Create Workspace and Update Workspace that attaches a user profile, the record for one end customer, to a Claude Platform workspace. From then on, each inference request sent through the workspace has to carry that same `uprof_` ID. The API rejects a request that names another profile, and it also rejects one that names none. In the Python SDK, a request carries the ID like this:

```python
client = anthropic.Anthropic()

message = client.messages.create(
    model="claude-opus-5-6",
    max_tokens=1024,
    messages=[{"role": "user", "content": "Hello, Claude"}],
    user_profile_id=profile_id,
)
```